Before making a first call to Claude from Java, check the machine for JDK 25 or newer and confirm that Gradle or Maven is reachable on the `PATH`. Only one of the two build tools is needed. Next, prepare a project folder containing a Java source directory, which is usually `src/main/java/`:

```bash
mkdir -p claude-quickstart/src/main/java && cd claude-quickstart
```

These are the setup requirements of the Claude API quickstart for the Anthropic Java SDK, and the file it places in that directory is named `QuickStart.java`.